Ask what is taking up room in an agent's fixed context before picking a Claude API feature to shrink it. If the answer is schemas for a long list of tools, of which each request uses a handful, the fit is tool search. If the answer is instructions that matter only for particular tasks, such as a procedure for triaging bug reports, the fit is Skills. Either pattern defers the detail until it is needed.